Anthropic's Claude Cowork product guide gives two pieces of advice on how to word a request for a research brief. First, the user should tell Claude Cowork who will read the brief and what decision it should support, not just what topic it covers. Second, the user should ask for citations from the start, because, in the guide's words, "retrofitting them is painful." The guide's example prompt addresses the brief to product leads and includes the line "Cite the source file for each claim."